`scope` and `owner_user_id` are fields on three skill activities in the Claude Compliance API feed (`GET /v1/compliance/activities`): `claude_skill_created`, `claude_skill_deleted` and `claude_skill_replaced`. `scope` tells whether the skill is the member's own or the organization's, and its possible values are `"organization"`, `"personal"` and `"unspecified"`. `owner_user_id` is a string. Both fields are optional and can be null. Skills that work as plugins are recorded under `claude_plugin_*` activity types instead.